Delete External Key is an endpoint of the Claude API that deletes an external key config. It uses the HTTP `DELETE` method on this path:

```
DELETE /v1/organizations/external_keys/{external_key_id}
```

The `{external_key_id}` segment is replaced with the ID of the External Key to remove. One condition applies to every call: if any workspace still references the config, the Claude API rejects the request.